To run Claude Code's `/ultrareview` from a CI job or a script, where no interactive session is available, version 2.1.120 introduced a dedicated subcommand. A script can read the findings from stdout, ask for raw output with `--json`, and check the exit status: 0 means the run completed, and 1 means it failed. That subcommand is `claude ultrareview [target]`.

```bash
claude ultrareview --json
```